**Q: What does the "Staff the desk" button actually create, and is it all stored in `desk.json`?**

On the Setup tab of the research-desk workshop (a Claude Managed Agents exercise in Anthropic's cwc-workshops repository), that button creates a Skill, three more Agents and a memory store. Two of the agents are specialists, a financials extractor and a risk analyst, and the third is a filing analyst that coordinates them. The memory store is named `desk-memory`; it holds the desk's long-term knowledge and is mounted into every session as a filesystem. All of these resources are persistent and versioned. The local `desk.json` file records only their ids, and the Setup tab links each resource to the Claude Console.